A developer building an internal audit dashboard for a game studio finds an attestation in Anthropic's current results that is newer than any event he has stored for that control. He wonders how far back to search, and when to stop waiting.

This is row 10 of the daily Security posture check in the Claude Compliance API, which compares the endpoint's results with stored Activity Feed activities. Re-read the feed from the newest stored activity for that security control. If none is stored, start from the attestation's `attested_at`, inclusive. The 15-day wait for a late activity counts from `attested_at`.

If nothing arrives in that time, he stores a placeholder, a record standing in for the missing activity. Its key has two parts: the control and `attested_at`. On his first run for an organization, he stores it at once, with no review.